No single request can hold the sprawling repository that a software-audit service must inspect, so its developer runs one session of a top-tier model per chunk and winces at the invoice. The orchestrator strategy fits: one model hands parts of the work to subagents on the next model down, up to 25 at a time. It is built with multiagent orchestration in Claude Managed Agents by configuring an orchestrator agent and the subagents it can call, each with its own model.

On work larger than one context window, Anthropic measured about a third less cost than the orchestrator's model alone at its default effort, with no measurable quality loss. The measured pairing was Claude Opus 5.5 with Claude Sonnet 5.5 subagents on a defect-search benchmark. For the service's routine jobs, the developer should measure accuracy and cost before delegating.